The Vasara plugin for Claude searches legislation and case law. On the legislative side, its marketplace listing names Lithuanian national legislation together with EU regulations and directives. For case law, it names five courts: the Constitutional Court, the Supreme Court, the Supreme Administrative Court, the CJEU (Court of Justice of the European Union) and the ECtHR (European Court of Human Rights).